# Troubleshooting Claude Code cloud sessions: missing files, commands, and sessions

These entries cover Claude Code sessions that run on cloud infrastructure and appear at claude.ai/code.

**A file I expected is not in the diff view.** The diff view shows the session's changes and by default compares them against the base branch. In that comparison the file list can be incomplete for two reasons. If nothing has been pushed yet, it can leave out changes produced by commands Claude ran, such as a formatter. If changes have been pushed, it can leave out anything changed since the most recent push. The fix is the same in both cases: ask Claude to commit and push.

**`/resume` doesn't work.** Cloud sessions support built-in commands whose output is text. `/resume` runs only in the terminal interface, and commands of that kind aren't available in the cloud.

**The session reached the context limit without compacting.** Compaction summarizes the conversation to free up context. A cloud session can reach the limit before compacting on Claude Haiku 4.5, Claude Sonnet 4.5, Claude Opus 4.5, and earlier models, and on Sonnet 4.6 and Opus 4.6 when they use extended context. Sessions on other models compact automatically before the auto-compact window is full.

**A session is gone from the sidebar.** It may have been archived. Hovering over a session, opening its **⋯** menu, and choosing **Archive** takes it out of the sidebar's session list. Open https://claude.ai/code/sessions?surface=archived to see archived sessions. Hover over the one you want, open its **⋯** menu, and select **Unarchive** to return it to the sidebar.